A developer at a clinic-software company, whose organization has HIPAA readiness enabled on the Claude API, wants Claude to operate web pages that show protected health information (PHI). Her shortcut for screening features is to send a test request and see whether it gets refused.

The test is unreliable. A feature marked "No" for HIPAA in the feature eligibility tables must not carry PHI, and the API can't be counted on to stop it. The browser use tool (`/v1/messages` with the `browser` toolset) shows the gap: it is not covered under HIPAA readiness, yet requests that include it are not blocked.

Some ineligible features do return a `400` `invalid_request_error` naming what was refused, and the fix is to remove them and retry. Before sending PHI, she checks the table, the HIPAA Implementation Guide and her signed Business Associate Agreement, the official source of truth.